The "ready to spec" label in Warp's GitHub issue triage signals that a contributor can start building product and technical specs against an issue. In Warp's demonstration on a sample issue, the triage agent's inner skill, its file of domain knowledge, did a solid job but missed this one label. A Warp maintainer caught the gap and left feedback directly on the issue, explaining both what he expected and why, which made it actionable and easy for the agent to absorb later.